Billing Settings for a Claude Team plan is where an organization can add or update its Tax or VAT ID after signup is already complete. The edit is not retroactive. A new or corrected ID applies only to future billing cycles, and invoices that were previously completed stay as they were issued.